The Workspaces page of Claude Platform, `https://platform.claude.com/docs/en/manage-claude/workspaces.md`, describes what can be done with workspaces via API. Operations exist to create a workspace, to list workspaces and to archive a workspace. Managing the members of each workspace is available via API as well. These operations are grouped under the Admin API's area, organization management.